Having decided against Workload Identity Federation, a developer on a freight-quote chatbot stares at an empty terminal and wonders what comes first. He is deploying the Helm chart for MCP tunnels on Claude Platform (research preview) by manual provisioning.

The first steps happen in the Claude Console. He creates the tunnel, gets its tunnel token, and notes the tunnel domain shown on the tunnel's detail page. That domain goes into `values.yaml`:

```yaml
setup:
  enabled: false

gateway:
  config:
    tunnel_domain: YOUR_TUNNEL_DOMAIN_HERE
```

He swaps the placeholder for the recorded value. `gateway.config.tunnel_domain` is required whenever `setup.enabled` is false. A programmatic-access example may not show the key at all: with `setup.enabled` true, the chart takes the domain from the Secret and injects it as a `-tunnel-domain` flag instead.